**Anthropic managed** is the Claude Console card for storage that Anthropic runs. It matters in the separate Claude Platform workspace that a company creates before serving a customer who isn't eligible for Enterprise Frontier Safeguards (EFS). That workspace has EFS off and Human Review (an Anthropic team's review of what safety monitoring finds) on. Models that require 30-day data retention need the **Anthropic managed** card there.